A physician who runs a small walk-in clinic finishes an encounter summary and wants to see which diagnosis codes a coder would submit for that patient's visit.

The ICD-10-CM Coding Skill in the Claude for Healthcare plugin takes this kind of input. Given a clinical note, such as a visit note, encounter summary or discharge note, it produces the diagnosis codes a coder would submit on the claim for that encounter. Three things shape the result:

1. Claim selection decides which conditions belong on the claim and which stay off.
2. Documented specificity means coding exactly what the clinician documented.
3. Verified lookup confirms every code against a current ICD-10-CM source instead of recalling it from memory.

The physician gets a list of codes for that one encounter. The skill does not replace certified coder review, and final responsibility for the claim stays with the billing provider.